**Our managed settings only set `forceLoginGatewayUrl`. If a laptop has an old claude.ai login or API key on it, I assume Claude Code keeps using that?**

No. From Claude Code 2.1.265, a machine with `forceLoginGatewayUrl` in managed settings is a Claude apps gateway session from startup, the same way as one with `forceLoginMethod: "gateway"`. A leftover claude.ai login or API key is not used.

An earlier release, 2.1.261, had dealt with the other setting. Machines whose managed settings pin `forceLoginMethod: "gateway"` were changed to ignore a leftover API key or claude.ai login and to ask for `/login`. Bedrock, Vertex AI and Foundry sessions were unaffected by that 2.1.261 change.